**A cache miss that starts ahead of the breakpoint**

After a tool loop ends and the user sends text, the prompt cache can miss at a point earlier than the breakpoint on the tool's output. The order of blocks in a Claude API conversation explains why.

```text
Assistant: [thinking 1] [tool_use]
User:      [tool_result, cache breakpoint]
```

Claude's reasoning in `[thinking 1]` comes before the `tool_use`, so it is part of the content cached up to the breakpoint. A model that strips earlier thinking by default, such as Claude Haiku 4.5, removes that block when the text message arrives, and the miss begins there despite the breakpoint on the `tool_result`.